**`privileged` reach and shell command syntax**

The `privileged` value of `reach` in the Claude Enterprise Plugins API has a condition that concerns the body of skills and commands. A plugin version meets it when one of its skills or commands holds the syntax for a shell command below the frontmatter. The reason is that Claude Code can execute such a command before the text goes to Claude. The condition also covers text that an argument or a plugin option can turn into a shell command.